**What do the "cmek" error codes mean?**

*I'm new to the Plugins API for Claude Enterprise. My logs show `cmek_key_disabled` as an `error_code`, and a teammate once saw `cmek_key_network_blocked`. Both were 400s, so did we send malformed requests?*

These codes point at your organization's key. "CMEK" refers to a customer-managed encryption key, which encrypts a plugin version's files and five of its fields in organizations that use one. Both `cmek_key_disabled` and `cmek_key_network_blocked` arrive with HTTP status `400`, and both mean that the key is unavailable. You see them on archive downloads, plugin creates, version creates, and served-version changes. Deleting a plugin in the library marketplace can also return `cmek_key_disabled`. Restoring the key clears them.